**Q: My understanding is that Crunched's ability to find the right information in a huge workbook simply arrived with Claude Sonnet 4.5. Correct?**

That gets the order wrong. Crunched, the AI Excel analyst for finance and consulting firms, built its own context searching and management system before Claude Sonnet 4.5. Anthropic's case study on the company calls this system Crunched's core differentiator. It gathers precisely the right information for each task, which lets Crunched operate accurately on workbooks of any size. Sonnet 4.5 came afterward and extended what the existing system could do. Co-founder Michael Sakowski said that the model "increased its range by a lot."